# Worked example: disabling stale MCP app widgets

Suppose an MCP app has a tool that shows an order picker, and Claude calls it twice in one conversation. According to the `build-mcp-app` skill of the `mcp-server-dev` plugin (repository `anthropics/claude-plugins-official`), the second call does not refresh the first picker. The host mounts a second iframe next to the first, and the first persists in the transcript, because widget instances are long-lived, have no explicit "submit and close", and are never reused across calls.

Both pickers are now clickable. A click on the older one could still call `app.sendMessage` and inject a message into the chat after the newer picker has appeared. The skill's remedy lets instances announce themselves on a `BroadcastChannel` so that older ones can make themselves inert:

```js
let superseded = false;
const seq = Date.now() + Math.random();
const bc = new BroadcastChannel("my-widget");
bc.onmessage = (e) => {
  if (e.data?.seq > seq) {
    superseded = true;
    document.body.classList.add("superseded"); // opacity:.45; pointer-events:none
  }
};
bc.postMessage({ seq });

// Guard outbound calls:
function safeSend(msg) {
  if (!superseded) app.sendMessage(msg);
}
```

Trace the two pickers through this code. The first computes its `seq` and posts it. Later the second computes a larger `seq`, since `Date.now()` has advanced, and posts that value. The first picker receives a number higher than its own, sets `superseded` to `true` and adds the `superseded` class to its body, which is meant to carry opacity .45 and `pointer-events:none`. From then on its `safeSend` calls send nothing, while the second picker keeps working.